**Checklist before asking Anthropic to review my connector for sign-up?**

**Answer:** For sign-up from your connector (a Signing in with Claude beta feature), you usually request the review once these hold for your OAuth app in the Claude Console:

- Its status is **Active**. An app in **Testing** has to be published for review first.
- **Who can link** reads **Any Claude user**. An app limited to your organization has to be opened to other people.
- No other review is open. An earlier connector request counts as one.

Also make the Claude sign-in button on your login page visible to everyone. People who sign up through the **Continue with Claude** dialog box rely on that button to sign in again.